The access check for Managed Agents on Claude Models on Google Cloud (Anthropic managed) happens at one moment: when a session or a deployment is created. It is not repeated while either one runs. As a result, revoking an identity's access leaves that identity's running sessions and its deployments going. Managed Agents itself is available on this platform and is called through the platform's Google Cloud SDK client, which is in beta, for example `AnthropicGoogleCloud` in Python or `googlecloud.NewClient` in Go.